**Code review: history management in a Python computer use agent**

The agent under review uses Claude's computer use tool on a model with preserved thinking. It prunes old screenshots and builds its thinking settings like this:

```python
def thinking_config(just_pruned):
    config = {"type": "between_tools"}
    if just_pruned:
        config["block_binding"] = {"prefix_mismatch_behavior": "drop_block"}
    return config
```

**1. Incompatible type.** `"drop_block"` tells the Claude API to discard thinking blocks invalidated by pruning, but it works with neither `"between_tools"` nor `"disabled"`. Switch to `"adaptive"`. If `"between_tools"` has to remain, strip all `thinking` and `redacted_thinking` blocks following the earliest pruned screenshot in application code.

**2. Applied only once.** The setting belongs on the first pruned request and on each one afterward, together with the `thinking-binding-controls-2026-08-01` beta header:

```python
def thinking_config(has_ever_pruned):
    config = {"type": "adaptive"}
    if has_ever_pruned:
        config["block_binding"] = {"prefix_mismatch_behavior": "drop_block"}
    return config
```

**3. Reconsider pruning.** Screenshots cost roughly 1,000–1,800 input tokens apiece, and history must shrink before the image count and request size limits are reached. With preserved thinking, on-demand compaction (beta) is the recommended route; pruning suits other models. The author suggested tool result clearing as a replacement. It saves tokens and keeps thinking valid, but cleared screenshots continue to count against both limits.

**4. Cache breakpoints.** The pull request description says every `tool_result` in a batch action (several actions in one turn) gets `cache_control`. Those act as one breakpoint while each consumes one of the four allowed. Place one after the system prompt and tool definitions, then up to three on the last `tool_result` of the newest turns, advancing them each turn.